The Superhuman Mail plugin, an email and calendar assistant for Gmail and Outlook in the Claude marketplace, has tools for managing the inbox and accounts. Its tool list of 24 entries includes these six:

```
update_thread
trash_thread
mark_spam
unsubscribe
update_personalization
list_accounts
```

The listing names managing multiple Gmail and Outlook accounts as something users can do from Claude.